**Changing some of a project's tags while keeping the rest**

An administrator who wants to change one tag on a Claude project doesn't need to resend the project's whole set of tags. Changes are merged into what the project already carries, so the values of unnamed tag keys stay as they were. The same call can set a tag or remove one. The method with this merge behavior is Update Project Tags, sent as `POST /v1/organizations/apps/projects/{claude_project_id}/tags`. It belongs to the Admin API for project tags, a beta for eligible Claude Enterprise organizations.